**How much of the development process can a team hand off to Factory?**

Factory's Claude Marketplace listing makes two claims on this point. The first is that teams can ship end-to-end work, which it describes as delegating features and fixes "through tested implementation." The second is that teams can automate the software development lifecycle (SDLC), from planning and coding to review, incidents and more. Taken together, the listing presents the Claude-powered platform as handling both individual pieces of work, such as a single fix, and whole stages of the lifecycle. These are the listing's own descriptions of what Factory can do.